**Q: What fields are in the Claude API's approve response for a spend limit increase request?**

The `IncreaseRequestApproveResponse` object has eleven fields:

- `type`, which defaults to `"spend_limit_increase_request"`
- `id`, a string
- `actor`, who submitted the request
- `created_at`, a date-time string
- `period`, which is `"daily"`, `"weekly"` or `"monthly"`
- `resolution`, how the request was resolved
- `resolved_at`, a date-time string
- `resolved_by`, who approved or denied the request
- `spend_limit`, a configured cap on metered spend for one scope and period
- `spend_summary`, the per-member effective-limit report row
- `status`, which is `"approved"`, `"denied"` or `"pending"`

Five of them can be `null`: `resolution`, `resolved_at`, `resolved_by`, `spend_limit` and `spend_summary`.